**Q: How does the Claude for Manufacturing quote skill pick a delivery date?**

It checks before committing. The `quote-build` skill in the Claude for Manufacturing plugin tells Claude to test the promised date against real shop load, and its quick-start rule reads: "Check the promised date against real shop load. Never quote a date blind."

The shop schedule and load come from a planning export, a CSV or XLSX file placed in the Microsoft 365 folder. In the skill's sequence, this check follows the cost build-up, the setup re-amortization and the margin line, and it comes before the customer quote and the internal cost-basis sheet are assembled.